For exploring data and discovering master data management (MDM) entities inside Informatica's IDMC platform, the Claude marketplace on claude.com lists a domain-agent MCP server. An MCP server makes tools available to an AI agent through the Model Context Protocol. This one appears in the marketplace as a plugin called Informatica Data Exploration.